The API format you want determines which AWS host to call for Claude. Converse or InvokeModel requests go to Amazon Bedrock at `bedrock-runtime.{region}.amazonaws.com`. Messages API requests on the path `/anthropic/v1/messages` go to Bedrock at `bedrock-mantle.{region}.api.aws`. For the Claude API's own `/v1/{endpoint}` paths, use Claude Platform on AWS, whose base URL is `aws-external-anthropic.{region}.api.aws`.